**Any advice on choosing the `name` for an MCP server? I was going to use a single letter.**

A single letter is valid. In Claude Managed Agents (beta), the `name` of a Model Context Protocol (MCP) server can be 1 to 255 characters long and has to be unique within the agent.

Consider where it gets used before settling on `g`. The value is what you repeat as `mcp_server_name` on the server's `mcp_toolset` entry in `tools`, which ties the toolset to the server. It also appears on MCP tool events in the session event stream, so a descriptive name such as `github` makes those events easier to read when an agent has several servers.